# Decision guide: which form of `claude plugin disable` to run

In Claude Code, `claude plugin disable` switches plugins off from the shell and leaves them installed. The right arguments depend on what you want off and for whom.

| Goal | Command |
| :- | :- |
| Turn off one plugin, letting Claude Code detect the scope | `claude plugin disable formatter` |
| Turn off a project-enabled plugin for you alone | `claude plugin disable formatter --scope local` |
| Turn off a plugin synced from claude.ai | `claude plugin disable formatter@synced` |
| Turn off plugins in bulk | `claude plugin disable --all` |

**Choose `--scope local` for a personal opt-out.** A scope is the settings file the command writes to. When the scope you pass doesn't declare the plugin but takes precedence over the one that does, Claude Code records an override there.

**Choose `<name>@synced` for plugins from claude.ai.** The same argument form works with `claude plugin enable` when you want the plugin back.

**Choose `--all` (short form `-a`) for a sweep.** It covers installed and synced plugins, with an exception for any plugin your organization requires and for the dependencies of those plugins. It stands alone: adding a plugin name or `--scope` isn't allowed. A bare `claude plugin disable`, with no name and no `--all`, doesn't mean "everything". It prints `Please specify a plugin name or use --all to disable all plugins` and exits `1`.

**Expect a failure in two cases.** If another enabled plugin depends on the one you named, the command fails and lists the dependents to disable first. If your organization requires the plugin as a synced plugin, the command fails and saves nothing.